**The same download error on every attempt**

If retrying never changes the message that Claude Desktop on third-party (3P) shows for its VM workspace bundle or Claude CLI binary, look at the network path first. Requests may be refused, a different page may arrive instead of the expected file, or the transfer may end early, and the workspace bundle is larger than 1 GB. These symptoms usually trace to a web filter, secure web gateway, or proxy sitting in front of `downloads.claude.ai`. Less often, the files are locked or quarantined on the device itself by its security software.